**How to create a weekly scheduled deployment with the Python SDK**

This procedure makes a Claude Managed Agents agent start a session every week through a scheduled deployment, a beta feature (beta header `managed-agents-2026-04-01`). It assumes that `client` is your Python SDK client and that `agent` and `environment` already exist.

1. Supply the agent ID and the environment ID. A deployment cannot be created without both configurations. Files, GitHub, memory stores and vaults can be left out.
2. Write at least one initial event in `initial_events`. It must be a `user.message` or a `user.define_outcome`, and it starts the work of every session.
3. Define the `schedule` with `"type": "cron"`, an `expression` and a `timezone`. Schedules can be as fine as the minute level and no finer.
4. Call `client.beta.deployments.create`:

```python
deployment = client.beta.deployments.create(
    name="Weekly compliance scan",
    agent=agent.id,
    environment_id=environment.id,
    initial_events=[
        {
            "type": "user.message",
            "content": [{"type": "text", "text": "Run the weekly compliance scan."}],
        },
    ],
    schedule={
        "type": "cron",
        "expression": "0 20 * * 5",
        "timezone": "America/New_York",
    },
)
```

5. Read `schedule.upcoming_runs_at` in the returned deployment object. It lists the next fire times, such as `"2026-05-09T00:00:00Z"`, so a mistaken expression or timezone shows up before the first run. The same object carries an `id` like `depl_01xyz`, a `status` of `"active"`, a `paused_reason` of `null`, and `schedule.last_run_at`.

If you define the deployment in a file for `ant apply`, the text under the frontmatter serves as the `user.message`.